**Self-hosted Claude Managed Agents: what the customer runs**

Self-hosted Claude Managed Agents, which Anthropic announced in private beta on November 12, 2026, places every part of the service in the customer's own cloud or on-premise. That includes the harness (which calls Claude), the sandboxes (where the agent's code runs), credentials, and session history. The customer operates three things: the Managed Agents server, its database, and the workers where agents run their shell and file tools.